**Spotting plugins that act on a member's machine**

Some plugin contents act in the place where a member's session runs, which can be that member's own computer: hooks of every type, monitors, LSP (Language Server Protocol) servers, workflows, app settings, tools pre-approved through `allowed-tools`, and shell-command syntax in skills or commands. Data can leave from there too, as with a hook posting to a URL. When a version has one of these and declares no MCP server, CLI, or equivalent, the Claude Enterprise Plugins API labels it `reach: privileged`.